At a courier firm, the HR system fires an event when a dispatcher leaves or transfers. A developer wants leavers removed from Claude Enterprise and logged out on every device, while transferred staff simply move to another team.

The two paths use different Admin API user management scopes on an Enterprise Admin API key. The leaver path needs `write:members`, which removes members, changes member roles, creates and withdraws invites, and signs members out everywhere (that last action is in beta). The transfer path needs `write:rbac_groups`, which adds and removes group members and also creates, renames and deletes groups.

An automation handling both events should hold both scopes. Neither covers read endpoints, so looking up the person or the group first calls for `read:members` or `read:rbac_groups` too. The primary owner selects all of these.